**`client.beta.files.download` and `files_upload_v2`**

`client.beta.files.download(f.id).read()` fetches the contents of a file through the beta namespace of the Anthropic Python SDK. The Claude Cookbook's Slack data analyst bot uses it on each file that the agent generated in a Claude Managed Agents session. It then hands the contents to Slack with `app.client.files_upload_v2`, where `app` is the Bolt for Python app, passing the channel, the thread timestamp and the file's name.

```python
content = client.beta.files.download(f.id).read()
app.client.files_upload_v2(
    channel=channel, thread_ts=thread_ts, filename=f.filename, content=content
)
```